Account managers routinely handle 50 to 100 accounts simultaneously, and the close knowledge of customers that a B2B founder has early on cannot survive as the company grows. "You can't give an effective account management experience with 1/50th of someone's attention," Jack Stettner told Anthropic in November 2025. Giving each customer the experience of a dedicated, one-to-one account manager is the goal of Ambral (YC W25), which he founded with Sam Brickman.